**Could someone just paste a working curl command for making a service account an admin of a workspace? I learn faster from examples.**

This request calls the Claude API's beta Create Service Account Workspace Member endpoint and assigns the `workspace_admin` role:

```bash
curl https://api.anthropic.com/v1/organizations/workspaces/$WORKSPACE_ID/service_accounts \
    -H 'Content-Type: application/json' \
    -H 'anthropic-version: 2026-10-21' \
    -H "Authorization: Bearer $ANTHROPIC_API_KEY" \
    -d '{
          "service_account_id": "svac_01SDCCSbTxrXDpWc1phhtcfK",
          "workspace_role": "workspace_admin"
        }'
```

Set `$WORKSPACE_ID` to your workspace's ID and swap in your own `service_account_id`. The variable name `$ANTHROPIC_API_KEY` can mislead: the bearer value must be an OAuth access token with the `org:admin` scope, from `ant auth login --scope org:admin` or a workload identity federation rule. An Admin API key is not accepted.